A month-end close in Anthropic's Small Business plugin follows one sequence and ends in one kind of packet whether the books are kept in QuickBooks, Xero or Zoho Books. The connectors for those ledgers do not expose the same data, though, so the reads and the signal for what "needs attention" have to be described per ledger. For Zoho Books, the month-end-prep skill does this in `zoho-books-reconcile.md`, found in anthropics/knowledge-work-plugins on GitHub next to `quickbooks-reconcile.md` and `xero-reconcile.md`.